**How to turn off the Claude Compliance API**

The Compliance API is the Claude Platform feature that records and exposes an organization's activity and content. These steps take you through disabling it.

1. **Accept the gap first.** Whatever activity and transcript content goes uncaptured during the off period is gone for good. Re-enabling the Compliance API later does not fill it in.

2. **Check whether your organization can do this itself.** A Claude Console organization with Enterprise Frontier Safeguards (EFS) can't disable the Compliance API on its own. Two features, Safety Cases and Access Transparency, depend on it. For a linked Claude Console organization that has accepted the EFS and Enterprise Data Controls terms, the toggle on the Compliance page at `platform.claude.com/data-controls/compliance` appears locked on.

3. **Work out which organizations are affected.** A Claude Enterprise tenant has one parent organization, and the workload organizations beneath it are its linked organizations. If you turn the Compliance API off for the parent, any linked Claude Console organization with Enterprise Frontier Safeguards still has it on.

4. **Switch the toggle off.** Use the **Compliance API** toggle, the same one that enabled the feature during setup.

5. **Ask for help if it won't turn off.** Contact your Anthropic account team, or Anthropic support at support.claude.com.

As an example, an owner of a parent organization switches the toggle off and then sees that one linked Claude Console organization still shows the Compliance API as on. If that organization has Enterprise Frontier Safeguards, this is the expected result.